An organization that runs self-hosted Sentry uses its own hostname when connecting Sentry to Claude Tag, replacing the preset value `sentry.io`. That value sits in the connect form's "Allowed websites" field. The API key obtained from Sentry has its own place on the same form: paste it into the field labeled "Claude's auth token" before saving the Sentry connector with Connect.